**Changing deeper Claude Code behavior from a plugin**

A plugin author who wants to alter how Claude Code itself behaves, at a deeper level than plugins could reach before, needs version 2.1.287 or later. That release, dated October 1, 2026, allowed plugins to modify deeper behavior. The name of the feature is Claude Mods, and an individual modification of this kind is called a mod. One of them, "You should know", was built into Claude Code in that release.